A volunteer coordinator for a food bank tracks shifts in an app built with WeWeb's no-code editor. She needs a new column for pickup location, a few more rows of volunteers, and a view of the table for one team. Her question is whether Claude can work with the app's data as well as its pages. The WeWeb plugin listed in the Claude marketplace includes these table and data tools:

- addRowToWeWebTable
- addWeWebTableColumn
- addWeWebTableConstraint
- createTableView
- createTableIntegration
- createTableViewIntegration

By their names, addWeWebTableColumn fits the location column, addRowToWeWebTable fits the new volunteers, and createTableView fits the team's view. The remaining three concern table constraints and integrations. The plugin's listing, at claude.com/marketplace/plugins/weweb, describes it as a way to build WeWeb projects using Claude.